A developer's name, logo, trademarks, and other branding tied to a submitted MCP server, plugin, app, Skill folder, or other software can be shown in Anthropic's directories. Anthropic displays them for the purpose of identifying and promoting three things to users and the public: the developer's software, the directories themselves, and the Anthropic Services. The license behind this is worldwide, royalty-free, and non-exclusive, and the developer grants it on submission through the Anthropic Software Directory Terms.